**Q: I saw something called Oneteam in the Claude marketplace. What kind of product is it?**

Oneteam describes itself as an Employee Experience platform. Its own wording is "The modern Employee Experience platform to connect, train, and retain the people who represent your brand every day." The three aims named there are connecting, training and retaining those employees. The Claude marketplace listing is for Oneteam's connector, which gives Claude access to a user's Oneteam platform. Through it, Claude can work with areas such as the social feed, academy courses, documents, forms, surveys and analytics using natural language.